Adspirer Social Ads, a paid social agent in the Claude marketplace, exposes ten tools. Its listing names them as follows:

```
activate_ad_accounts
competitor_ads_research
get_connections_status
get_meta_campaign_performance
get_tool_schema
get_usage_status
meta_ads_read
meta_ads_write
tiktok_ads_read
tiktok_ads_write
```

Four of the names begin with `get_`. Another four form a read and write pair for Meta Ads and a matching pair for TikTok Ads.